**A teammate says my error case is missing a `break`**

In our Go service I handle `BetaManagedAgentsSessionErrorEvent` from a Claude Managed Agents stream by printing it and nothing else. He thinks that's an oversight. Who's correct?

**Answer.** You are. A session error event is something to report, not a signal to stop reading, because work can stay open after the error. The case prints `event.Error.Message` and lets the loop go on to the next event:

```go
switch event := stream.Current().AsAny().(type) {
case anthropic.BetaManagedAgentsSessionErrorEvent:
    fmt.Printf("\n[Error: %s]\n", event.Error.Message)
}
```

The loop exits elsewhere: on `BetaManagedAgentsSessionStatusTerminatedEvent`, or on `BetaManagedAgentsSessionStatusIdleEvent` with a `StopReason.Type` other than `"requires_action"`. Session error events are also separate from `stream.Err()`, which the Anthropic Go SDK has you check once the `stream.Next()` loop has finished.